Approval of your company for Enterprise Frontier Safeguards (beta) doesn't guarantee that a given organization can accept the terms. When it can't, the Verification Portal displays **Setup isn't open for this organization yet**, and **Contact support** is the way forward. When Anthropic didn't approve the application or an earlier approval has ended, the wording is **Not eligible yet**. Reapply with **Apply again** once the time stated on the page arrives, or use **Contact support** if no time is given.